**Change note: turning on Resumable Messages in an app with a hand-written Claude retry**

*Background.* Our service calls the Claude API and handles refusals itself. A refusal is a response with `stop_reason` set to `refusal`, returned when a safety classifier declines a request. Claude Platform offers three ways to retry such a request on another model. Server-side fallback (beta) has the API retry inside one request, client-side fallback (beta) is one setting on the SDK client, and writing your own retry covers custom logic. We needed custom logic, so we wrote our own.

*How the retry works today.* An app with its own retry redeems fallback credit, which saves it from paying for a second cache write. Redemption is the developer's job, so our retry code takes the fallback credit token and redeems it.

*What changes with Resumable Messages on.* Two things about a refusal are different:

1. The block that was interrupted is left out of `content`.
2. The refusal can return a token to resume on another model, and that token replaces the fallback credit token.

*Work items.*

- Find any code that expects the interrupted block to be in `content`, and remove that assumption.
- Update the retry path, which currently looks for a fallback credit token, to work with the resume token that takes its place.
- Handle the case where no resume token comes back. A refusal *can* return one, which is not a promise that every refusal does.

*Unchanged.* We still check `stop_reason` before reading content, and we still send the retry to a different model.